# Close Briefing: Which Records to Pull and What to Check

Before amounts are booked at month-end, each entry type draws on its own records. This briefing summarizes what the journal-entry-prep skill in Anthropic's Finance & Accounting plugin, published in the GitHub repository anthropics/knowledge-work-plugins, advises for four of them.

**Uninvoiced goods and services.** Accounts payable accruals are calculated from employee expense reports submitted but awaiting processing, from recurring vendor arrangements (utilities, subscriptions, professional services), from contracts where the service has been rendered and no bill has arrived, and from open purchase orders with confirmed receipts.

**Fixed assets.** Depreciation should be run from the fixed asset register or schedule. New additions need to be verified for the correct useful life and method. The preparer also looks for disposals or impairments that require a write-off and makes sure that book and tax depreciation tracking remain consistent.

**Prepaid expenses.** The working record is an amortization schedule listing each item's start date, end date and monthly amount. New prepaids should reach it promptly. Two reviews accompany it: one for immaterial items that should be expensed in full, and one for cancelled or terminated contracts that need accelerated amortization.

**Payroll.** The salary accrual comes from comparing working days in the period with the pay period. Bonus accruals should mirror the plan's target amounts, performance metrics and payout timing. Employer-side taxes and benefits belong in the accrual as well, and the skill names FICA, FUTA, health and 401k match. A liability for PTO/vacation accrual is tracked only if policy or jurisdiction requires it.